**Running the browser toolset with `tool_runner`**

`Anthropic().beta.messages.tool_runner` in the Anthropic Python SDK accepts a browser toolset driver instance in `tools`. Here `MyBrowser` (the driver), `example_policy` (the URL policy) and `backend` are your own code:

```py
from anthropic import Anthropic
from my_browser import MyBrowser, example_policy

with MyBrowser(backend, url_policy=example_policy(["example.com", "iana.org"])) as browser:
    runner = Anthropic().beta.messages.tool_runner(
        model="claude-sonnet-5-6",
        max_tokens=1024,
        tools=[browser],
        messages=[{"role": "user", "content": "Open example.com and tell me the page heading."}],
    )
    for message in runner:
        print(message)
```

The runner never closes the browser, so closing is your job, and the `with` statement handles it here. One driver instance can therefore serve several runs.